**Reasoning is tied to the content that came before it**

Whatever Claude reasons about in a thinking block, it reasons about the material in front of it at that moment: the `system` prompt, the `tools` definitions, and all messages so far. For the third thinking block in a chat with Claude Fable 5.1, that means the system prompt, the tool list, and each message ahead of that block. Claude Platform names this preceding content the block's prefix. It is the thing compared by the prefix check, which models with preserved thinking run on requests that return thinking blocks.